When a GrowthBook feature flag has gone stale, it can be either archived or deleted, and automated code-reference inlining accompanies that cleanup in one Claude marketplace plugin. The plugin's listing describes the process as safe and points users to this command for stale flag removal:

```
/growthbook:flag-cleanup
```

The command comes from the GrowthBook Skills plugin.